Priya maintains the login service for a scheduling company, and she wants it to accept AI clients from other vendors by fetching a description that each client publishes about itself. Before shipping, she asks what security reading is actually mandatory.

In the Model Context Protocol (MCP), these fetched descriptions are Client ID Metadata Documents, and her login service is the authorization server, the component that issues access tokens. The MCP authorization specification (2026-07-28) says that an authorization server implementing Client ID Metadata Documents MUST consider the security implications in Section 6 of the OAuth Client ID Metadata Document specification. Three key considerations give Priya her review agenda: authorization server abuse protection, which covers Server-Side Request Forgery risks when fetching documents; risks from `localhost` redirect URIs; and trust policies that decide by domain which documents to accept.